**Our reviewers dislike implicit defaults. How do I spell out in the Python SDK call itself that we, not the linked customer, are paying?**

Use the beta Messages method, add the beta header through `betas`, and set `bill_to` to `"self"` in `billing_policy`, the Linked billing field that picks the payer:

```python
import anthropic

client = anthropic.Anthropic()

message = client.beta.messages.create(
    model="claude-opus-5-6",
    max_tokens=1024,
    messages=[{"role": "user", "content": "Hello, Claude"}],
    betas=["user-profiles-billing-2026-10-01"],
    user_profile_id="uprof_01HV9Z",
    billing_policy={"type": "billing_policy", "bill_to": "self"},
)
```

`user_profile_id` stays, so the request still counts toward that customer's user profile. The header isn't optional in this form, since the request sends `billing_policy`. Linked billing is part of the Claude Platform OAuth beta. If Anthropic has limited your organization to billing customers, expect the Claude API to refuse this call with `linked_billing_required`.